A Claude API conversation can show higher input token counts in follow-up turns after Claude has searched the web earlier on. The reason is that retrieved results are metered as input tokens in later conversation turns too. The same metering applies inside a single turn in which Claude performs several searches in a row. A cost estimate for the web search tool should include its results on the input side in both situations.